How can a server decide to trust an MCP client on first contact? It can look at which HTTPS domain hosts the client's metadata, read what the metadata says, and weigh domain reputation and security policies. Those three signals form the trust model that the Model Context Protocol (MCP) proposal SEP-991, created 2025-07-07, describes for Client ID Metadata Documents, the mechanism in which a client's identifier is a URL pointing to its JSON metadata.